A GitHub Action job started by a pull request calls for a scan of that pull request's changes, while a job started by a schedule, a manual run or any other event calls for a scan of the branch that is checked out. In the Claude Security plugin for Claude Code, a single skill covers both situations with nobody attending the session, and later steps of the job pick up the report it leaves behind. That skill is ci-review.